**Planning for two clouds after a merger**

Nadia, a platform engineer, now supports two merged teams. One reaches Claude through Bedrock. The other uses Vertex, has its own way of supplying Google credentials, and estimates prompt size by counting characters. Both depend on old releases of the Anthropic TypeScript SDK.

For Bedrock, version 0.16.0 (2024-03-04) added the messages API. For Vertex, version 0.19.0 (2024-03-19) added support for overriding Google auth, and it noted that the API was no longer in private beta. Version 0.33.0 (2024-12-17) added token counting for Vertex.

That gives Nadia a minimum for each need: 0.16.0 for Bedrock messages, 0.19.0 for the Google auth override, and 0.33.0 for replacing the character estimate with Vertex token counting. A shared baseline of 0.33.0 or later comes after all three releases.